**Q: I assumed the set of MCP servers is fixed once my Python agent starts, so I've been restarting everything to change it. Is that really necessary?**

That assumption predates version 0.1.46 of the Claude Agent SDK for Python, which added MCP control methods for managing MCP (Model Context Protocol) servers at runtime. The release introduced `add_mcp_server()` for adding a server and `remove_mcp_server()` for removing one.

Alongside those two methods, version 0.1.46 added `McpServerStatus`, a typed representation of an MCP server's status. With that version or a later one installed, use these runtime methods when the set of servers has to change while your agent is running.